"Duplicate Events" is an entry in the Team Chat webhook troubleshooting guide of the Zoom plugin for Claude, which is partner-built and lives in Anthropic's knowledge-work-plugins repository. It states that webhooks from Zoom's Chatbot API can be delivered more than once. Its recommended remedy is to add idempotency to the integration, and it suggests storing the IDs of events that have been processed, if such IDs are available.